A travel writer who works in Claude wants to check opening hours, read a few museum websites and pull details from them without switching windows. She needs Claude to reach the open web.

Parallel Search is one answer. It is a plugin, an add-on that extends Claude, listed in the Claude marketplace at claude.com/marketplace/plugins/parallel-search. The listing describes it as "Web search, web research, and web scraping for public pages." Scraping here means pulling content out of a page, and the scope is stated as public pages, which is what the museum sites are.

To get it, she opens the listing and chooses "Add to Claude," which opens in a new tab. Some features, such as Research, require sign-in, and tool availability varies by account and client.